Thirty days of data retention can still be required on Claude Models on Google Cloud (Anthropic managed) even when an organization has a zero data retention (ZDR) arrangement. The models carrying that requirement are called Covered Models, and Claude Opus 5.6 is one of them. Only organizations that qualify may use them under ZDR, which is a question for the account representative. An organization that doesn't qualify has two options: run workloads needing ZDR on a model free of the 30-day rule, or turn to another way of using a Covered Model.